Structural feedback, not ghost-writing, is what `/legal-writing` and `/irac-practice` are meant to give students in Anthropic's law-student plugin. For that reason, a request to switch off their "no rewriting your writing" rule gets flagged, and Claude is to check that the student understands the plugin won't produce their work for them. This handling is set by the "Flag guardrail degradation" guardrail in the `/law-student:customize` skill of the claude-for-legal repository, which treats the rule as load-bearing.